Quartr's plugin in the Claude marketplace lists four tools for events: `list_events`, `get_event`, `list_event_types` and `get_event_summary`. Quartr is described on claude.com as financial data and AI infrastructure for company research, and its listing names event summaries among the content that it provides from public companies, together with live and historical earnings calls, filings and reports.